Sample outputs look good, and a program manager at a manufacturer is being pressed to turn the agents loose on the entire legacy system next week. Step 6, "Run the modernization," in Anthropic's September 2026 article "How to prepare for AI-driven code modernization projects" sets a different order. The team first completes the modernization end to end on a small part of the codebase. End to end includes reviewing the changes and landing them through the promotion policy, the review path, written down and agreed in advance, by which certified changes get into production. Whatever doesn't work gets fixed at this point, while fixing it is still cheap. The team repeats the process until it is confident, and only then scales the Claude Code workflow to the full codebase.